Twenty is the ceiling to plan around when deciding how many Skills to attach to one call to Claude. An application with 25 Skills, for instance, cannot list them all in a single Messages API request and has to select no more than 20. The limit applies per request to Agent Skills, the folders of instructions, scripts, and resources that are named through the `container` parameter.